**Profile containers are on, but some users still lose their work**

Leila supports Windows virtual desktops at a university, and the desktops reset when people sign out. She deployed FSLogix profile containers so that each person's profile carries over between sign-ins. Even so, a researcher reports that her chats and slide decks in Claude Desktop on third-party (3P) disappeared overnight.

The location of the researcher's data is the thing to check. FSLogix keeps `%LOCALAPPDATA%\Claude-3p\`, but it doesn't keep the package's `LocalCache` folder. Where a user's Claude Desktop data is in a `Packages` folder, FSLogix profile containers therefore aren't enough.

Users lose any data that isn't kept, such as chats, tasks, memory, designs, and slide decks. Leila finds out which users have their data in a `Packages` folder, and she treats FSLogix alone as insufficient for them until that data also survives from one sign-in to the next.